A robotics lab runs its agent's shell and file operations on its own machines, near the test rigs. The engineers wrote calibration instructions in `.claude/skills/calibration/SKILL.md` in GitHub and expected the platform to pick them up from the repository, as it did in an earlier trial on Anthropic-run containers.

Claude Managed Agents has two environment types. In `cloud` environments Anthropic runs the prebuilt tools on the session's container, and in `self_hosted` environments your own worker supplies and runs the file and bash tools. Repository skills, which are discovered in a mounted repository's root `.claude/skills` directory, work in cloud sandboxes only.

The reason is that they depend on the `github_repository` resource, and self-hosted sandboxes don't support that resource. To load the calibration skill from the repository, the lab has to run the session in a cloud sandbox.